# Worked Example: Which Review Notices an API Key Sees

Suppose an integration calls the List Review Notices endpoint of Anthropic's beta Compliance API, which lists Anthropic's notices to the organizations within the API key's reach:

```
GET /v1/compliance/review/notices
```

Imagine three notices to such an organization. The key can read cases A and B but not case C.

1. The oldest notice has only case A in its `case_ids`. It is returned, since the key can read its one case.
2. The middle notice has cases A and C. It is left out. The rule requires read access to every case in `case_ids`, and access to case A does not make up for case C.
3. The newest notice has cases A and B. It is returned.

Under the default newest-first order, notice 3 comes before notice 1.

Reading notice 3 on its own is the job of Get Review Notice, which takes the `notice_id` in its path and reads that one notice:

```
GET /v1/compliance/review/notices/{notice_id}
```

Now assume notice 3 is an `action_taken` notice. The action that such a notice reports has the type `BetaComplianceReviewNoticeAction`, whose documented variants are `BetaComplianceReviewWarningLetterAction`, `BetaComplianceReviewOrganizationBannedAction` and `BetaComplianceReviewOtherAction`. The integration can handle these three by name, but it also needs a path for anything else. Anthropic's documentation warns that new action types can appear and tells callers to accept one they don't know.